At a bicycle-parts distributor, a customs-code lookup agent runs on Claude Opus 5.5 and asks Claude Fable 5.1 for a second opinion on hard items. The finance dashboard reads only the top-level token totals in each Claude API response, and it shows less spend than expected.

That second opinion comes from the advisor tool, a beta feature in which the model running the loop consults a stronger model on demand. With the advisor tool enabled, some tokens are reported only in `usage.iterations` and never appear in the top-level `usage` totals. Enabling compaction has the same effect.

To fix the dashboard, sum cost over the entries in `usage.iterations` instead of the top-level counts. Entries for `advisor_message` are priced at the advisor model's rates, here those of Claude Fable 5.1, not the rates of Claude Opus 5.5.